A small publisher is adding automatic chapter summaries to its e-book reader, and the feature runs on Claude Haiku 4.5. Before launch, the product lead asks the developer how the model was tested for safety. So far the developer has only a specifications table listing a 200K-token context window, 64K max output tokens and prices, none of which answers the question.

The document to read is the Claude Haiku 4.5 system card. Anthropic publishes it to cover two subjects for this model: its safety evaluations and the deployment decisions made about it. It is hosted on Anthropic's main site:

```
https://www.anthropic.com/claude-haiku-4-5-system-card
```

The system card should not be confused with the similarly named system prompt. Anthropic also publishes the system prompt that Claude Haiku 4.5 uses on claude.ai and the Claude apps, but safety evaluations are in the card.